**Adding a logging step before each session runs**

An event-ticketing site wants to record every incoming session in its dashboard before the refund agent starts working. The developer, using TypeScript and a self-hosted Claude Managed Agents environment, claims items with `new WorkPoller()`, writes the log line, and passes each item to `handleItem()`. That `EnvironmentWorker` method handles one already claimed work item and returns when the worker finishes with the session.

One poller option has to change in this arrangement. By default, `autoStop` is `true`, so the poller posts a stop signal for each item after the loop body finishes with it. `handleItem()` posts the stop itself, so set `autoStop` to `false`.

Python follows the same rule with `handle_item()` and `auto_stop` set to `False`. Go uses `HandleItem()` with `AutoStop` set to `param.NewOpt(false)`. Managed Agents is in beta, with the header `managed-agents-2026-04-01`.